An hourly agent job that starts several minutes past the hour is behaving normally in Claude Managed Agents, a beta feature. Scheduled deployments, which create an agent session on each cron firing, have their execution jittered to spread load. The delay can reach 15% of the gap between runs, is floored at 5 seconds, and never exceeds 9 minutes; 15% of an hour is exactly that 9-minute cap. A later step that depends on the run has to allow for this lateness, because the times in `schedule.upcoming_runs_at` show the exact configured schedule without the jitter.